In recent versions of Claude Desktop on 3P, the third-party deployment, a prompt appears the first time Claude is about to send a file to a given managed MCP server, and later uploads follow tool policy and permission mode. A local Code session also prompts for files that lie outside its folders, unless it runs in Bypass permissions. Keeping people from saving Claude's files to Google Drive takes a block on `*create_file`. These rules go with the upload key, `mcpFileUploadsEnabled`.